**My understanding is that the road trip planner was rewritten to show different Managed Agents features when it moved to claude-quickstarts. Right?**

No. The version in anthropics/claude-quickstarts demonstrates the same four features as the old version in anthropics/claude-cookbooks. Three things changed in the move:

1. Setup and teardown. The two agents, the environment and the vault are now defined in YAML under `agents/`, created with `./agents/setup.sh` and the `ant` CLI, and torn down with `./agents/teardown.sh`.
2. Configuration. The app reads `.env` instead of `.env.local`, and resource IDs are named `CLAUDE_*` instead of `ROADTRIP_PLANNER_*`.
3. The directory name, which is now `roadtrip-planner` with a hyphen.

These differences matter mainly to anyone who set up the old version of this Claude Managed Agents example.